`connect_to_server` in the Ruby Model Context Protocol (MCP) client tutorial takes the path of a server script and decides how to launch it. `File.extname` supplies the extension, and a `case` expression maps it to a command:

```ruby
command = case File.extname(server_script_path)
when ".rb"
  "ruby"
when ".py"
  "python3"
when ".js"
  "node"
else
  raise ArgumentError, "Server script must be a .rb, .py, or .js file."
end
```

Only those three extensions are accepted, and every other one raises the `ArgumentError`.